**Q: Our art director wants the Xsolla sign-in screens to match our game's brand. Can Claude help with that through the Xsolla AI Toolkit, and which screens would it affect?**

The Xsolla AI Toolkit plugin in the Claude marketplace includes a skill for this called login-styling. It applies a custom visual style, theme or brand to the Xsolla Login widget, specifically Login Widget 2.0, whose package is `@xsolla/login-sdk`. The screens covered are sign-in, sign-up and password reset. The skill's primary path is API-based. Integrating Xsolla Login itself, the player identity layer, is handled by a different skill in the plugin, login-setup.